**Patent mode and civil mode output in `/claim-chart`: a comparison**

The `/claim-chart` skill in Anthropic's claude-for-legal repository (Litigation Counsel plugin) covers two kinds of chart: patent claim charts and civil element charts. The two modes share an output structure and differ in columns and vocabulary.

**Common to both.** A markdown table is always required, one per claim, defense or patent claim per target. The work-product header from the `## Outputs` section of `~/.claude/plugins/config/claude-for-legal/litigation-legal/CLAUDE.md` is prepended.

**Table columns.** The skill's examples use these header rows, patent first and civil second. A pin cite is a citation to an exact location, such as a page or line.

```markdown
| [#] | Element (verbatim) | Accused feature | Evidence (pin-cited) | Mapping | State | Verified |
```

```markdown
| [#] | Element | Evidence supporting (pin-cited) | Evidence contradicting | Strength | State | Verified |
```

**What follows the table.**

| Item | Patent mode | Civil mode |
|---|---|---|
| Defenses / thresholds | Invalidity, indirect and willfulness flags | Affirmative-defense flags, and Iqbal/Twombly flags pre-pleading |
| Priority output | Needs-evidence list | Gap list |
| Third list in the conclusion line | Construction-dependent elements | Disputed elements |

After the priority list, both modes call for a "what cuts which way" summary of the strongest and weakest elements, then the conclusion line, then a citation-verification note.

The conclusion line reads "This skill does not conclude." It lists the elements that are mapped or supported, the elements that need evidence or are in a gap state, and the third category shown above, and it says that attorney judgment is required. The verification note says that every pin cite, case, column/line and deposition page:line must be checked against the original material.